A fitness coaching app's developer needs to change only the advisor model on the lead agent and fears wiping out its list of helper agents.

In Claude Managed Agents (beta), an update that keeps the `multiagent_20261001` type (unavailable on Amazon Bedrock) changes only what it sends. This block leaves `workflows` and `subagents` untouched:

```json
{
  "multiagent": {
    "type": "multiagent_20261001",
    "advisor": { "type": "enabled", "model": "claude-opus-5-6" }
  }
}
```

The rules are as follows:

- Omitted settings and fields retain their stored values.
- Anything sent as `null` returns to its default, along with everything inside it.
- A `predefined_agents` list that is sent replaces the stored list, so adding one helper means sending them all.
- A setting sent with a different `type` replaces the stored one, and its omitted fields take defaults.
- Each object sent must carry its `type`, and an enabled `advisor` must carry its `model`.